**Streaming methods on the message thread helper**

`thread.stream(...)` streams one turn of a message thread in the Python, TypeScript and Ruby SDKs. A message thread (Claude API beta, header `message-threads-2026-08-12`) keeps a conversation on the server briefly, and the SDK helper manages its create and continue requests. The other SDKs name the method differently:

```
C#    thread.SendStreaming(...)
Go    thread.SendStreaming(ctx, params)
Java  thread.sendStreaming(...)
PHP   $thread->sendStream(...)
```

The C# method has one timing detail: calling it is not enough to send the request, which goes out once you begin reading the stream.